**The Zoom Video SDK for Web is event-driven**

The Zoom Video SDK for Web is event-driven, which means an application must listen for events and render or detach videos accordingly. The Video SDK Web reference in the partner-built Zoom plugin (anthropics/knowledge-work-plugins) marks this point as critical. One required event is `peer-video-state-change`, which signals that another participant's video state has changed.

```javascript
client.on('peer-video-state-change', async (payload) => {
  const { action, userId } = payload;

  if (action === 'Start') {
    const element = await stream.attachVideo(userId, VideoQuality.Video_360P);
    container.appendChild(element);
  } else if (action === 'Stop') {
    await stream.detachVideo(userId);
  }
});
```